`agent` is a nested object in the example response of Get Session Thread (Amazon Bedrock), a beta Managed Agents endpoint of the Claude API. It has ten fields: `id`, `description`, `mcp_servers`, `model`, `name`, `skills`, `system`, `tools`, `type` and `version`. The `type` value is `"agent"`. In the example, the agent's `name` is `"Researcher"`, its `version` is `1`, and both `mcp_servers` and `skills` are empty arrays.